**What can be edited on an existing Claude Enterprise group with the update endpoint?**

Exactly one field: `name`. `POST /v1/organizations/rbac_groups/{rbac_group_id}` in the Admin API is a rename call. It offers no way to attach roles to the group, and it doesn't alter who belongs to it; membership has its own endpoints under `/v1/organizations/rbac_groups/{rbac_group_id}/members`. Here is the rename in Python, using an Enterprise Admin API key with `write:rbac_groups`:

```python
client = anthropic.Anthropic()

group = client.beta.organization.rbac_groups.update(
    "rbac_group_01UvWxYzAbCdEfGhIjKlMn", name="Platform Engineering"
)
```

Groups provisioned by your identity provider (`source_type: "scim"`) can't be renamed this way. The request returns 400 because the provider owns them.